Anthropic's "Preparing your security program for AI-accelerated offense" advises replacing long-lived secrets with short-lived, narrowly scoped tokens issued by an identity provider. Its reason is that static API keys, embedded credentials and shared service-account passwords are among the first things found by an attacker using model-assisted code analysis. The guidance notes that every major cloud has a managed secrets store. Moving the single most widely shared credential into one and rotating it is described as a useful forcing function for the rest.